When someone wants a GoHighLevel AI agent to go live, pause or stop, the agent has to be moved between three states: on, off and suggestion mode. MakeBox's AI Agents for GoHighLevel plugin for Claude makes this change after checking that the agent is ready to talk to customers, using the skill called `switch-agent-mode`.